`<name>@synced` is the ID under which `claude plugin list` shows a plugin that reached Claude Code from your claude.ai account, meaning a plugin you turned on for that account or one your organization turned on for its members. The same plugins are also visible in the `/plugin` panel in a session. You can turn a synced plugin off at your own scope, except when your organization requires it.